An unchanged certificate authority (CA) after another setup run is expected on a Claude Enterprise MCP tunnel, since the setup component holds on to a CA it already has. Replacement of a setup-created CA therefore includes a deletion, and its order matters: confirm there is room for a new CA, remove the old one in the cluster or on the first host, and start setup right away. Server certificate renewal is impossible in the gap, and there is no undo. The step is titled **Delete the stored CA**.